**How would name resolution leak anything?**

*Maybe a naive question, but DNS only turns names into IPs. Why should I care if my self-hosted Claude Managed Agents sandboxes can use the Kubernetes cluster's DNS?*

A lookup carries data, so code in a sandbox that can query cluster DNS can send data out in its lookups. This path opens when a network policy gives cluster DNS to all pods, because the sandbox pods are included.

It matters when `egress.mode`, the `cma-values.yaml` setting that limits what sandboxes can reach, is `closed` or `gateway`. In those two modes, find every policy that grants cluster DNS to all pods and exclude pods labeled `anthropic.com/role: sandbox` from it. A sandbox's startup checks can miss this access, so a clean start doesn't show that the exclusion is in place.